**Since `resources.add` takes the session ID first, I assumed `resources.delete` does as well. A teammate flagged it in review. Who's right? This is Claude Managed Agents in Ruby.**

Your teammate. The two methods in the Anthropic Ruby SDK order their arguments differently. For `delete`, the positional argument is the resource ID, and the session ID is passed with the `session_id:` keyword:

```ruby
# add: session ID is positional
resource = client.beta.sessions.resources.add(session.id, type: "file", file_id: file.id)

# delete: resource ID is positional, session ID is a keyword
client.beta.sessions.resources.delete(resource.id, session_id: session.id)
```

The second call detaches the resource from the session. Use the resource's own ID, which looks like `"sesrsc_01ABC..."` and comes back from `add`. If you didn't keep it, look it up with `client.beta.sessions.resources.list(session.id)`.